While debugging a Claude API integration, a developer may need to know if a tool call was really issued by Claude's code in the code execution container. That question arises with programmatic tool calling, the feature under which Claude invokes tools from a script it writes. The answer is in the `caller` field, which is the thing to inspect to confirm a programmatic call.